**Q: I always assumed an agent is frozen until its tool call returns. So if I remember a second task halfway through a deploy, I just wait, right?**

Not with async tools in Claude Managed Agents (beta, header `managed-agents-2026-04-01`). They exist for the case where a slow custom tool, meaning a tool your own code runs, would otherwise leave the user waiting.

Say you asked a release agent to deploy `main` to staging and then remembered that the release note is due. Your client starts the deploy in the background and sends the agent "While that runs, draft the release note." The agent can write the draft during the deploy instead of after it ends. The order of the agent's messages differs from run to run, and a tool that finishes quickly can complete before the draft arrives.